**What still limits a mod's own tool calls**

Deny rules and organization policy continue to govern the tool calls that a Claude Code mod makes for itself. An ask rule written by the user does not produce a permission prompt for them, and no prompt is raised in `dontAsk` or `-p` runs either. The calls in question are `$.tool.call` and `$.mcp.call`, and the change to their prompting was made in Claude Code 2.1.321.